# Encryption keys and environment keys in self-hosted Claude Managed Agents

Two unrelated kinds of key can go wrong when a self-hosted Claude Managed Agents installation moves back to an earlier state. They fail at different moments and have different fixes.

**The encryption key** becomes a problem after a key rotation. The log of the old server says `sealed under a different encryption key`. Supply two variables, in the `cma-server-keys` Secret on Kubernetes or the old `.env` on Docker Compose, and start the old server again:

- `CMA_STORE__CREDENTIALS_ENCRYPTION_KEY` holds your newest encryption key.
- `CMA_STORE__CREDENTIALS_ENCRYPTION_KEYS_RETIRING` holds, for a redeploy, the new release's value if there is one. For a restore, it holds the encryption key that the server had at backup time.

**An environment key** belongs to one environment, and on Kubernetes its trouble appears later. Once the servers have started, a Job compares each environment's key with the database. A restored database has no record of a key that was created after the backup, so the Job fails and `helm upgrade` fails with it, although the servers are ready.

The Job's log confirms this. Run the server's `helm upgrade` again and, while it waits, read the log from a second terminal in which `$server` holds the name of the server's Deployment:

```bash
kubectl -n cma-server logs job/$server-environment-<environment-name>
```

The environment name comes from `environments` in the server values file.

An environment key is replaced instead of supplied. When the log says `Secret {namespace}/{name} records key {key}`, run `kubectl -n <namespace> delete secret <name>`, and then run the server's `helm upgrade` once more to get the Secret back with a new environment key. For any other error in that log, keep the Secret and fix the reported problem.